**Questions and Answers: Connecting Claude to Blackthorn Forge MCP**

*How does Blackthorn Forge MCP connect to Salesforce?*
Blackthorn Forge MCP, Blackthorn's MCP server for operating Blackthorn Events from Claude, uses Salesforce OAuth 2.0 + PKCE as its authorization method.

*Does Claude learn the user's Salesforce password?*
According to Blackthorn, it does not. The company says that the password is never visible to Claude, and that refresh tokens, which keep the connection authorized, are stored encrypted at rest.

*How many tools does Claude get after connecting?*
Blackthorn's listing in the Claude marketplace carries two numbers. Its headline mentions "over 100 available tools," and its longer description says that the connection gives Claude 94 tools across the event lifecycle.

*Which tools does the listing identify by name?*
Four appear under its Tools heading: `salesforce_sobject_create`, `salesforce_sobject_get`, `salesforce_sobject_update` and `salesforce_soql_query`. SOQL, which appears in the last name, is Salesforce's query language.

*What can Claude do with attendee and registration records?*
It can create them, update them, look them up and manage them.

*Can it handle speakers and sponsors as well?*
Yes. Blackthorn describes two actions for this group: Claude can create and update speaker and sponsor records that are tied to the team's events.